An administrator at a health-insurance analytics firm is about to upgrade six analysts so they can use Claude Code. Several of them keep older reports inside Cowork tasks on their laptops and haven't opened those tasks in months.

The firm's Claude Enterprise organization has the HIPAA configuration applied, so the order of steps matters. Before giving members access to Claude Code, which includes moving them from a **Chat** seat to a **Chat + Claude Code** seat, she should ask them to copy any work they need out of their task folders. These are the per-task folders in `local-agent-mode-sessions`, inside the Claude Desktop data folder, holding each task's transcript, uploaded files, and outputs.

After the change, their computers can permanently delete Cowork (local mode) tasks inactive for longer than `cleanupPeriodDays`, which is 30 days by default. She changes the seats only once the analysts have copied their reports.